**Where App Attest is configured in a Swift app**

App Attest, the Claude Platform authentication method for iOS and macOS apps that call the Claude API straight from the device, is configured in Claude for Foundation Models, Anthropic's Swift package for Apple Foundation Models. The app passes the client ID of its Claude Console app integration to the package:

```swift
.appAttest(clientID: "clid_...")
```

This package is in beta, requires the OS 27 betas, and its APIs might change during the beta. App Attest works only for requests sent to `api.anthropic.com`, and only on a physical device with a Secure Enclave. Development in the Simulator uses an API key instead.